`sessions.events.send` is the Claude Managed Agents method that Anthropic's Deal Desk workshop uses to send user events into a session. The workshop sends three event types with it: `user.message` for chat messages, `user.define_outcome` for defining outcomes, and `user.tool_confirmation` for confirming gated tool calls.